The action-creator skill in the email-agent demo of Anthropic's claude-agent-sdk-demos repository gives Claude five steps to follow when a user asks for an action template, a file defining a one-click email operation. First, clarify the user's context: vendors, customers, teams, workflows, and which parameters vary per execution. Second, write the TypeScript file in `agent/custom_scripts/actions/`. Third, create it with the Write tool. Fourth, check that all required parameters are defined. Fifth, confirm with the user that the action matches their workflow.